**Approval needed** marks a Claude Tag credential that a teammate submitted through a setup link and that no admin has approved yet. The credential waits on the **Requests** tab of **Notifications** or **Home** in claude.ai admin settings, reachable at https://claude.ai/admin-settings/notifications?tab=requests. It stays in that state until an admin reviews and approves it. Credentials like this belong to connectors, which give Claude its own account in a tool so it can act there from Slack channels.